**Decision guide: new rule, shared rule or catch-all in Tres Finance ERP mapping**

When designing ERP rules for an organization on Tres Finance, the tres-erp-rule-suggestions skill in the TRES Finance plugin for Claude Code has Claude present the most consolidated, minimal rule set first. These questions follow from its principles and from how the rule engine works.

**Must one rule set every account for a transaction?** No. A transaction can match multiple rules, and the engine accumulates accounts from all of them. An asset rule can supply `inventory_account`, a tag rule `income_account`, and a wallet rule `fee_account`.

**Which layer does the mapping belong to?** There are five. Rules that set `inventory_account` per asset or per wallet are the inventory layer. Tag rules that set income or expense by transaction type are the behavioral layer. Fee, gain and loss accounts have the fee/gain-loss layer. Narrow rules for edge-case combinations are the override layer. The default layer is the catch-all fallback for all account fields.

**Do several tags share a target account?** Make them one rule with multiple tags. Tags are grouped by target account, not by purpose.

**Is it a revenue or partner tag with fewer than 50 transactions?** Suggest a generic catch-all income account, unless the user wants dedicated rules.

**Does a specific combination need a different account from the broad rule?** Add a narrow rule in the override layer. For the same account field, a rule with more conditions takes precedence over a broader one.